Tool changes in a system message are a beta, append-only way to add or remove tools during a Claude Opus 5.6 conversation. The request carries the change in a system message and includes the beta header for the platform in use, while the `tools` parameter stays as it was. This satisfies the prefix check, which requires `system`, `tools`, and earlier messages to be unchanged when a thinking block is sent back. Prompt cache hits are kept as well.